**Routing across model families while summarizing from code**

A service that routes conversations among several models on the Claude API needs each one to return a summary when asked. Claude Haiku 5.5 is the listed Haiku model. Sonnet is covered at 4.6, 5, 5.5 and 5.6, and Opus at 4.6, 4.7, 4.8, 5, 5.5 and 5.6. Claude Fable 5, 5.1 and 5.2 qualify, as do Claude Mythos 5, 5.1, 5.2 and Claude Mythos Preview. These are the select models for which the Messages API has on-demand compaction in beta (header `compact-2026-09-04`).